**In Claude Agent SDK plan mode the plan always comes back as response text, right? That's the only place my Python code looks.**

Not always. With `permission_mode="plan"`, where the agent plans without executing, it may deliver the plan in any of three ways:

1. As direct text in the message stream, which is the ideal case.
2. With the Write tool, saved to `~/.claude/plans/`, Claude's internal plan system.
3. With the Write tool, saved to a custom path.

Code that reads only the response text can miss the plan in the second and third cases. Robust capture handles all three. The Claude Cookbook chief of staff notebook, configured with `claude-opus-5-5`, collects streamed text, records Write tool calls, and checks `~/.claude/plans/` for a recent file.